Replacing the token of a Claude Platform MCP tunnel (research preview) on a Docker Compose host with programmatic access ends with three commands, which run the setup component, read the token file and restart cloudflared:

```bash
docker compose run --rm setup
export TUNNEL_TOKEN=$(sudo cat data/tunnel-token)
docker compose up -d cloudflared
```

Some preparation comes first. The shell needs your Workload Identity Federation identifiers and a fresh OIDC JWT, and the `setup` service command in the compose file needs a higher integer in its `--token-version` argument.